**Cross-rep variance as a ranking key**

Cross-rep variance is how much an eval case's result differs between repetitions of the same run. In an eval hill-climb on a Claude-powered app, it identifies the discriminating cases: rank all cases by their cross-rep variance in the baseline run and keep the top K. Rounds then use those K cases, which lowers the cost. A loop trimmed in this manner is not finished until the full set has been run on both the baseline and the winning configuration as confirmation.